A freelance engineer named Tomás works with three clients, each with a separate cluster. Before letting Claude touch anything, he wants to know which of the three it will end up talking to.

With the Kubernetes MCP Server, a plugin in the Claude marketplace that manages clusters via kubectl, two defaults settle the question. First, the server loads its kubeconfig, the file in which kubectl contexts are configured, from this path by default:

```
~/.kube/config
```

Second, the server automatically connects to the current kubectl context. Whichever context is current for Tomás is the one the server connects to.

So Tomás checks that `~/.kube/config` is a valid kubeconfig file with contexts configured and that the current context belongs to the client he intends to work on. The Kubernetes MCP Server then connects to that context automatically.